**Q: We picked up a matter in a neighboring state. The legal-clinic `/deadlines` skill adjusts to whichever court the case is in, doesn't it?**

A: No. In Anthropic's claude-for-legal legal-clinic plugin, the `deadlines` skill's calculations and warning thresholds assume the jurisdiction set in the clinic's `CLAUDE.md` configuration file. The skill cautions that deadlines, tolling rules, computation-of-time rules and local court practices vary materially by jurisdiction and by specific court. It names three situations that need extra care: a matter involving a different state, a specific court's local rules, or a federal vs. state forum question. In any of them, the skill says to confirm the deadline against the governing rule with your supervisor before relying on it. Your out-of-state matter is the first of those situations.